**Tunnel OAuth configuration: four reasons to select it**

Tunnel OAuth configuration, the Claude Enterprise connector setting that stores OAuth URLs for an MCP server behind an MCP tunnel, is the right method if any one of these holds:

- Clients on your own network read the authorization server's or the MCP server's metadata document to sign in.
- You can't edit both documents.
- You prefer to keep tunnel hostnames out of them.
- The authorization server adds its own issuer to the redirect after sign-in, as Keycloak does.

Split metadata, which lists a browser hostname and a tunnel hostname in the documents, fits only when none applies.